Whenever his agent needs facts from outside the project, Darnell looks them up in a browser and pastes what he finds into the prompt. He maintains a small charting library and would like the agent to do that looking itself.

The Claude Agent SDK has a `WebSearch` tool that adds web search capability. Darnell includes it in the list of allowed tools, which are the tools pre-approved for the agent. In Python the options look like this:

```python
options = ClaudeAgentOptions(
    allowed_tools=["Read", "Glob", "WebSearch"], permission_mode="acceptEdits"
)
```

The TypeScript SDK takes the same settings in the `options` object passed to `query`:

```typescript
options: {
  allowedTools: ["Read", "Glob", "WebSearch"],
  permissionMode: "acceptEdits"
}
```

Here `acceptEdits` auto-approves file edits. The allowed list is a pre-approval rather than a limit, so other tools remain callable, subject to the permission mode.